Rafael has a release due in an hour, and his Claude Code cloud session is stuck on `The server has refused to renew this session's access to the model`. His organization runs sessions on its own runners in a self-hosted environment, which is in public beta on Team and Enterprise plans.

The warning means the session's `CLAUDE_CODE_OAUTH_TOKEN` expired and the runner got HTTP 400 when it asked for a new token. The runner keeps asking, but Rafael doesn't have to wait for that.

1. He starts a new session and continues his work there.
2. If the new session fails too, he or the administrator checks whether one of the company's own proxies or gateways gave the HTTP 400 answer.
3. If none did, they contact their Anthropic account team and provide the ID of the first session.